A "Disconnect my Claude account" button in a home-inventory app shows "Done" whenever the request succeeds, yet one customer says the link is still there. The app never read the response body. In Sign in with Claude (beta), the revocation endpoint `https://auth.claude.com/v1/oauth/revoke` lists the sign-in connection (the app's lasting link to the user's Claude account) that ended:

```json
{
  "revoked_connection_ids": ["ocon_01HV9Z"]
}
```

An empty list means the request unlinked nothing. Either the connection had already ended, or the token didn't meet the sign-in revocation rules. The app should check `revoked_connection_ids` before confirming anything to the customer. When the list is empty and the link might still be active, the developer unlinks in the Claude Console or has the customer unlink on claude.ai.